**Which of an agent's tools can finish later**

An IT helpdesk agent mixes several tool types: its own `scan_device` function, ticketing tools reached through the MCP connector, a server tool and Anthropic's text editor tool. The team wants every slow step to reply immediately and deliver its outcome afterward.

Async tools on the Claude API do this: a first `tool_result` has `status: "running"`, and the real result follows later. Only calls to a custom tool defined in the request qualify. These calls are excluded:

- server tools
- MCP connector tools
- Anthropic-schema client tools, such as bash, text editor, memory or computer use
- the wait tool, which Claude calls to pause for results

In this helpdesk agent, `scan_device` is the one candidate, since it is the custom tool. The team answers its calls with a running result and declares the wait tool in `tools`.